**Why is `granting_role_ids` empty?**

*Q: I expected `granting_role_ids` to always name the role behind a credential creation. On several Compliance API events it's empty. Is data missing?*

Probably not. In the `authorization_basis` of a `ccr_agent_proxy_credential_created` activity (`GET /v1/compliance/activities`), which explains how the actor was allowed to create a Claude Code agent proxy credential, `granting_role_ids` lists the custom roles, e.g. "rbac_role_01HX...", that granted the per-channel `claude_tag_channel:manage` permission.

Two cases leave it empty. If `via_full_manage` is true, the organization-wide Claude Tag management permission authorized the actor, so no per-channel role grant was evaluated. If `via_account_assignment` is true, the actor was directly assigned as the Slack channel's manager, and no role stands behind a direct assignment.